**Organization settings > Git providers** is where a GitHub organization that isn't linked yet gets linked, so that Claude Code cloud sessions can push to it under the unified HIPAA configuration on a Claude Enterprise plan. GitHub must be turned on under **Connectors** while the link is made, and whoever makes the link must be an owner of that GitHub organization. The Claude GitHub App must be installed in the GitHub organization, with access to each repository that sessions push to. The BAA doesn't cover data that leaves cloud sessions through GitHub.